**From session start to commit: when Claude Code's security checks fire**

Reviewing what changed in a turn needs a baseline, so the working tree is captured on `UserPromptSubmit`, and the diff is reviewed in the background on `Stop`. Pattern matching follows each `Edit`, `Write` or `NotebookEdit` through `PostToolUse`. A second `PostToolUse` registration watches `Bash` for `git commit` and `git push` and starts a background review of those. Before any of this, `SessionStart` sets up a Python environment. These hooks, which are code that Claude Code runs at set points in Claude's loop, make up the whole security-guidance plugin.